A sales enablement specialist can see a colleague's request to publish a skill to the whole company, but she has no button to approve it and no Add menu. A second question comes from her teammate, who submits the company's public listings and can't open the page for them.

Both come down to admin permissions on their Claude Enterprise custom roles. The Plugins & skills page and the Connectors page in organization settings require Libraries, at View or Manage. Her role has View, which makes Plugins & skills read-only: no Add menu, no availability settings, and no approving or denying publish requests. Approving requires Libraries at Manage.

The Directory page requires Directory management at Manage, an area with no View level. Managing Libraries also includes directory management.